When a skill, output style or plugin changes on disk while a TypeScript Agent SDK session is running, a reload call on the `Query` object brings it in. New or edited skills use `reloadSkills()`, from v0.3.163, which reports the skills now available. Style files use `reloadOutputStyles()`, from v0.3.261, which reports style names. Installed or edited plugins use `reloadPlugins()`, from v0.2.85, whose response covers commands, subagents, plugins and MCP server status. Its options have later minimums: v0.3.268 for `holdOnCacheImpact`, v0.3.301 for `addPlugins`.

```typescript
// q is the Query object returned by query()
const skills = await q.reloadSkills();
const styles = await q.reloadOutputStyles();
const plugins = await q.reloadPlugins();
```